Once a Canopy project exists its key is fixed, and removing a label or custom field brings up an impact warning first. Users can otherwise configure general details, enable or disable issue types, manage labels, components and custom fields, and set the workflow's board columns, status mapping and allowed status transitions. Two items are deferred to the future: custom issue types and auto-assign rules for workflows. These rules come from the project settings specified in the Canopy build plan, a JIRA-like app specification in Anthropic's archived GitHub repository anthropics/riv2025-long-horizon-coding-agent-demo.